**A slow token script stops the plugin download**

Priya maintains her company's internal Claude Code plugins as zip files on a private registry. After she added a retry loop to the script that fetches a registry token, installs stopped working.

That script is a `headersHelper` command: Claude Code (v2.1.238 or later) runs it and sends the JSON object it prints as HTTP headers. Three failures cancel the fetch or download the command was run for: a non-zero exit, a run longer than 10 seconds, and output that is anything other than a JSON object of string values. Her retries took the script past 10 seconds.

The fix is to finish within the limit, exit 0, and print only an object like this on stdout:

```json
{"Authorization": "Bearer eyJhbGciOiJSUzI1NiJ9"}
```

A stray progress message on stdout or a numeric header value would cancel the download in the same way.